Connecting Claude Code through a Claude apps gateway rules out changing effort by keyboard shortcut entirely. On a cloud provider, three things must hold: Claude Code is at v2.1.354 or newer, the model is Fable 5.1 or later or version 5.5 or later of Opus, Sonnet, or Haiku, and `CLAUDE_CODE_DISABLE_EXPERIMENTAL_BETAS` is not set. When all three are met, the effort shortcuts `Shift+Up`, `Shift+Down`, `Ctrl+X =` and `Ctrl+X -` step the level up or down for the session.